Halfway through refactoring a billing module in his browser, Kenji tries to move his Claude Code session to a different model and the change is refused. He opens a fresh session on that model as a workaround, and that request fails too.

Both refusals come from his organization's `availableModels` allowlist, the setting with which administrators restrict the models users can select. In a Claude Code cloud session, a mid-session model switch is rejected when the allowlist excludes the requested model. Starting over doesn't get around it. When the `availableModels` list in server-managed settings (the settings delivered from the admin console) is non-empty, the server rejects a request to start a cloud session on an excluded model, whether the request comes from claude.ai/code or from the Desktop app.

Kenji can continue on a model that the list permits or ask an administrator to add the one he wants.